**Our agent job sat paused over lunch and picked up right where it stopped. Nice, but where does Claude Managed Agents keep all that, and is there a catch?**

Claude Managed Agents, which is in beta, is stateful by design. A session (a running agent instance) is long-running, stores its conversation history, sandbox state, and outputs server-side, and resumes cleanly after a pause.

The catch is data retention. Because of that stored state, Managed Agents is not currently eligible for Zero Data Retention (ZDR) or for HIPAA Business Associate Agreement (BAA) coverage. ZDR has one exception: self-hosted Claude Managed Agents under Legacy ZDR, where you store the data yourself.